An architect at a shipping-container leasing company is designing an approval form for the instruction folders that teams want to attach to Claude. Her draft has a single "risky? yes/no" box, and reviewers keep disagreeing on how to fill it in.

The enterprise risk tier assessment for Agent Skills gives the form a firmer structure. Each Skill is evaluated against seven indicators before deployment is approved:

| Indicator | Concern |
| --- | --- |
| Code execution | High |
| Instruction manipulation | High |
| MCP server references | High |
| Network access patterns | High |
| Hardcoded credentials | High |
| Filesystem access scope | Medium |
| Tool calls | Medium |

Five rows are High and two are Medium. A Skill that bundles a `*.sh` script, for example, registers under code execution, while one containing `../` registers under filesystem access scope.